One line of configuration worries the developer of a bookstore chain's recommendation agent. His self-hosted Claude Managed Agents servers run on Kubernetes and consult the company's own authorization service (a policy engine used in place of the built-in roles). He needs to know which version of that line goes with which release as he moves to 0.20.0.

Each release accepts a different value:

| Release | Value |
| --- | --- |
| Old release | `auth.server/authorizer@v1` |
| 0.20.0 | `auth.server/authorizer@v2` |

The old release accepts only `@v1`, and 0.20.0 doesn't start with `@v1`. So he changes `auth.server/authorizer@v1` to `auth.server/authorizer@v2` in the new release's settings, which on Kubernetes means `server.config`, and leaves the old release's settings alone. He does this along with adding the new action names to his rules, before the servers are upgraded.